**We already verify findings in a later pass, so surely Claude Opus 4.8 doesn't need to hear about that while it hunts for bugs?**

It's worth telling it. If your code-review harness includes a separate verification, deduplication, or ranking stage, state explicitly to Claude Opus 4.8 that its job at the finding stage is coverage rather than filtering. Moving confidence filtering out of the finding step often helps. The recommended prompt carries a line for this:

```text
Do not filter for importance or confidence at this stage - a separate verification step will do that.
```

Teams without a later pass aren't excluded, because the prompt containing this line can be used even when no actual second step exists.